**Build timing for `build-report.mjs` and `build-report-lite.mjs`**

Both report builders in the claude-api skill's `/claude-api hillclimb` loop score a variant from whatever results exist at the moment they run. A variant is the version of the app tested in one round. If the eval runner is still appending results, the variant's row reflects only the cases that have finished so far. For that reason the build belongs after the round's runner has exited, and never while results are still being written.